**Q: Half my day is copying ticket text from our issue tracker and numbers from our monitoring dashboard into Claude Code so it has context. It works, but it's tedious. Am I missing something?**

That habit is the sign that you should connect an MCP server. MCP, the Model Context Protocol, is an open source standard that links Claude Code to external tools and data sources. Whenever you catch yourself repeatedly moving data from another tool into the chat, such as an issue tracker or a monitoring dashboard, that tool is a good candidate. After the server is connected, Claude reads from the system directly and can act on it too, rather than depending on whatever you pasted. Connect only servers you trust, since ones that fetch external content carry prompt injection risk.